**I'm new to the Claude API and worried about wrong answers. Where do I start?**

Begin with three basic prompting strategies for minimizing hallucinations, which are outputs that are factually incorrect or inconsistent with the given context.

1. Allow Claude to say "I don't know." Give it explicit permission to admit uncertainty.
2. Ground responses in direct quotes. For documents longer than 20k tokens, ask Claude to extract word-for-word quotes before it performs the task.
3. Verify with citations. Have Claude cite quotes and sources for each claim so that the response is auditable, or have it find a supporting quote for each claim afterward and retract any claim that lacks one.

All three can be written as instructions in your prompt. More advanced options exist, such as comparing several runs of the same prompt.